Before approving an AI coding tool for a logistics firm, a security reviewer writes down two questions. Where does the code travel when a developer asks for help? And can the tool alter files without anyone seeing what it intends to do?

Anthropic's Code Modernization Playbook covers both under the heading "Secure by design." On the first, it describes enterprise-grade security as code and queries going directly to AI models via encrypted APIs, without passing through intermediary servers. On the second, it says tools demonstrate their work transparently, showing planned changes and requesting approval before modifying code. The reviewer can apply both as tests for an agentic coding solution: confirm that the path to the model is direct and encrypted, and confirm that a person sees and approves planned changes before any code is modified.